**The audit log and Claude Tag channel managers**

The organization's audit log, read through the Compliance API, records the activity of Claude Tag channel managers, the people who configure Claude for assigned Slack channels. Three kinds of events land there: role channel assignments, credential changes, and Configure page changes. These events are not listed on the **Activity** page at `claude.ai/admin-settings/claude-tag/audit`, which covers scheduled work, memory, and network events.